An architect shares a renovation scope document in Claude Docs with a contractor from another company and gives him read-only access. The contractor asks for a copy he can keep on his laptop for site visits, and she assumes she will have to produce the file and send it herself.

Usually she won't. In Claude Docs, people can export most docs shared with them at any access level (Viewer, Commenter, or Editor), and that includes people invited from outside the organization. The contractor can most likely export the doc on his own.

He will see one extra step. Viewers, Commenters, and people from outside the organization are asked to confirm each export. The architect should also keep in mind that choosing Viewer access does not stop someone from exporting most docs.